**Can Claude Opus 5.6 size a migration roadmap for my team of engineers, or only guess at one task?**

It handles both. Claude Opus 5.6 can estimate the time for a single task or for an entire roadmap, and you don't have to change your prompts to get that. Just ask.

Two cautions apply. The numbers are rough. They also usually assume that the model itself does the work, which doesn't match your case. Because your engineers will do the migration, state that in the prompt, for example: "Estimate how long this roadmap will take. People on my team will do the work."